A founder's knowledge of a sector, such as its jargon, regulatory gotchas, edge cases, frustrations and the reasons that obvious solutions fail, can be turned into structured, searchable context that the product can reach. The route is extended conversations, projects and memory in Claude. This matters for domain experts with no coding background, who can now build products for sophisticated problems with agentic AI. Both claims come from the Scale-stage chapter of Anthropic's Founder's Playbook.